**New controls in Claude Code 2.1.275: a reference card**

Version 2.1.275 of Claude Code added a key, a command option and editor buttons, and it improved how a prompt marker is handled.

*A key for queued messages.* The send-now key has two bindings, ctrl+enter and ctrl+x ctrl+s. Either one interrupts the turn in progress and sends every queued message at once. Color marks delivery: a sent or queued message is gray until the model has received it.

*A marketplace option for installs.* The command below names a plugin along with its marketplace source, and Claude Code offers to add the marketplace before the plugin is installed.

```
/plugin install <plugin> --marketplace <source>
```

*A boundary in the system prompt.* When the text passed with `--system-prompt` contains the following line, everything above it is cached globally.

```
__SYSTEM_PROMPT_DYNAMIC_BOUNDARY__
```

This improvement to prompt caching matches how the SDK's array form already behaved.

*Additions to the VS Code extension.* The proposed-change diff tab now places accept and reject buttons beneath each change, which allows an edit to be reviewed change by change. A saved memory can be viewed, edited and deleted inside the Memory dialog. An attached image can be sent by itself, with no text typed to accompany it.